Reg-gap-analysis, a skill in the privacy-legal plugin of Anthropic's claude-for-legal repository, requires a source tag on every citation in the gap analysis. Citations drawn from model knowledge get one of three tiers, `[settled]`, `[verify]` or `[verify-pinpoint]`, in place of a single blanket "verify" tag. The skill's reasoning is that tiering surfaces the real verification work: "a reader who verifies everything verifies nothing." The tags are never to be stripped or collapsed.